Germany, France, the Netherlands and Ireland were the countries most active in national transposition of the EU AI Act as of May 2026, with national DPA sites as the place to follow them. For Commission implementing regulations covering conformity assessment, standards and the AI Office, the place to look for the latest versions is EUR-Lex. Both pointers come from `references/currency-watch.md`, the AI Governance Currency Watch in Anthropic's `ai-governance-legal` plugin.